An engineer at a ticketing company is comparing tools before starting a payments project. She has two questions about each one: can the assistant reach the payment provider's live service, and does it come with reference material?

For the SumUp plugin for Claude, the answer to both is yes. The plugin connects to SumUp's MCP server, and that connection is what gives it live API access. It also bundles detailed reference documentation for 18 integration types. Those types include server SDKs, terminal solutions for in-person payments, and online options such as the Checkout Widget and webhooks. Because the documentation ships with the plugin, it is on hand when she asks Claude to help build a SumUp integration for ticket sales.